A clinical director is asked to weigh in on which AI model should talk with people about their weight, a subject that many find painful. She wants to know what another health company looked for. When Wondr Health built its AI coach Wonda, the engineering firm Blank Metal came in planning to build on Claude, and Wondr's team selected Claude for its empathy. The team said: "For a healthcare use case, we needed a model that could handle sensitive, emotionally loaded conversations with accuracy, empathy, and no hallucinations." Jason Dehler, Blank Metal's Healthcare practice lead, said Wondr needed "an AI coach that could stay clinically accurate and know when to hand off to a human," adding, "That's not a task you can afford to get wrong." Wonda was built with Claude Opus 4.5 powering the coaching agent's reasoning.